Night shifts leave Kwame, a nurse, little time to look at his phone. He has Claude order groceries through its cloud browser, and the task keeps waiting for him to approve the sign-in. He would like it to go ahead without him.

Saved logins for Claude's browser tasks, announced in beta on Dec 18, 2026, has a setting for this. Kwame can set the grocery login to Always allow, so Claude can sign in without asking in most cases. The wording is "most cases," so he may still be asked at times.

The setting changes who holds the key. By default, a saved password is locked with the user's passkey and the user approves each sign-in. For logins set to Always allow, Anthropic holds the encryption key and can open the password. Kwame can choose it for the grocery site and leave his other logins on the default.